**Briefing: the guide "Zero Trust for AI Agents"**

"Zero Trust for AI Agents" is a guide published on claude.com at https://claude.com/resources/guides/zero-trust-for-ai-agents. Its subtitle describes it as "A security framework for deploying autonomous AI agents in the enterprise." The listed reading time is 69 minutes.

**Stated aim.** The guide says that it will show how to apply Zero Trust to agentic deployments while addressing current threat vectors. Zero Trust is the security approach named in the title, and agentic deployments are deployments of autonomous AI agents. Threat vectors are the routes by which an attack can arrive.

**Stated range.** The introduction marks out its coverage by naming two ends:

1. At one end is the work of establishing secure foundational capabilities, which the guide approaches through a tiered framework, meaning a framework arranged in levels.
2. At the other end is the work of running defensive operations "at the speed autonomous threats demand."

The first end concerns what an organization puts in place as a base, and the second concerns how its defense operates. The word "autonomous" appears on both sides of the guide's description: the subtitle applies it to the AI agents that an enterprise deploys, and the introduction applies it to the threats that set the pace for defensive operations.